An existing Claude model ID, such as `claude-opus-4-7`, does not receive updates to its weights or configuration from Anthropic. The snapshot that it maps to stays fixed. When an updated version becomes available, Anthropic ships it under a new model ID. This holds for the dateless IDs of the Claude 4.6 generation and later, even though no date in the string marks the snapshot.